**Q: Day to day, how does a Spotify engineer tell the Claude agent what to change? Is there some special app?**

Engineers describe the transformation in plain text instead of writing abstract syntax tree (AST) scripts, and there are two routes depending on the size of the job. For large-scale migrations, the prompts are version-controlled in Git, and Spotify's internal orchestration triggers the Claude Code agent to execute the transformation across repositories. For individual tasks, engineers interact with an internal Slack bot that triggers the agent in the background. Custom user interfaces weren't needed, because Spotify's focus was automated background coding. At the time of Anthropic's case study on Spotify's use of the Claude Agent SDK, hundreds of Spotify engineers were interacting with the agent.